**Restoring a withheld plugin in two steps**

Restoring access and shipping the fix can be separate steps when a content scan withholds a plugin. This works in the Plugins API for plugins that the organization owns and that sit in a `manual` marketplace. First, serve an older version that its own scan does not withhold. Later, once the corrected version scans as `pass` or `warn`, serve that one. The second step does not happen by itself, because the first one pins the plugin for good. Both steps use the same field, `served_version_id`.